Claude Opus 4.5 was priced at a more accessible point than previous Opus models when it launched on November 24, 2025. Anthropic introduced it as its most intelligent model, combining maximum capability with practical performance. The launch named complex specialized tasks, professional software engineering, and advanced agents as ideal uses, and reported step-change improvements in vision, coding, and computer use.